Extended thinking on Claude Platform, the deprecated `"enabled"` thinking type available on models such as Claude Opus 4.5 and Claude Haiku 4.5, makes Claude think at the start of each assistant turn that the developer doesn't prefill. A prefill is the beginning of a response supplied in the request. When a request includes a prefilled response, it is served with thinking off on models that accept prefill.